The first lines of the agent's reply are sometimes missing from a homework-help chat built on Claude Managed Agents. The Python backend sends the student's question, then starts listening for the answer.

The order needs reversing. A session's event stream delivers only events that occur after it opens, so whatever happens between sending and listening never arrives on it. The stream-first pattern in the Anthropic Python SDK opens the stream, sends the `user.message` event inside the `with` block while the stream is live, and then iterates.

```python
with client.beta.sessions.events.stream(
    session_id=session.id,
) as stream:
    client.beta.sessions.events.send(
        session_id=session.id,
        events=[{"type": "user.message", "content": [{"type": "text", "text": "Explain long division"}]}],
    )
    for event in stream:
        ...  # process events
```

Both calls take the same `session.id`, which identifies the student's session.